**Code review: mail configuration for a self-hosted Claude Managed Agents server**

A teammate proposed this settings file so that risk detection, the feature that flags high-risk sessions and pauses agents, can send alerts from a Kubernetes deployment. It is shown without the surrounding `server` and `config` levels.

```yaml
mail:
  host: smtp.example.com:587
  from: Agent Alerts <cma-server@example.com>
  recipients:
    - On Call <alerts@example.com>
  username: mailer
  password: your-password
console:
  url: http://cma.example.com/console
```

**`host`.** Remove `:587`. This setting names the SMTP server by hostname or IP address with no port attached, and the server's certificate must match the value.

**`from`.** Drop "Agent Alerts". The sender address in `mail.from` can't carry a display name.

**`recipients`.** The same rule applies to each entry in `mail.recipients`, so "On Call" has to go. Every address listed here gets every alert.

**`password`.** Take this line out. `mail.password` is environment only. On Kubernetes, add it to the `cma-server-keys` Secret as `CMA_MAIL__PASSWORD`, or to the Secret named by `server.secretName` if that is set. A values file with `earlierNames: true` uses earlier object names, so look those up first.

**`url`.** There are two faults. `console.url` must use `https`, since plain `http` works only for a loopback address or `localhost`. It also must have no path, so `/console` is not allowed.

The corrected version:

```yaml
mail:
  host: smtp.example.com
  from: cma-server@example.com
  recipients:
    - alerts@example.com
  username: mailer
console:
  url: https://cma.example.com
```